`X-Api-Key`, set on a single request, no longer overrides the client's key in the Python, TypeScript, Go and PHP SDK versions for Claude API version `2026-10-21`. The client sends its own key in `Authorization`, so the request carries both keys. These per-request forms are affected:

```python
extra_headers={"X-Api-Key": other_key}
```

```typescript
headers: { "X-Api-Key": otherKey }
```

```go
option.WithHeader("X-Api-Key", otherKey)
```

```php
'extraHeaders' => ['X-Api-Key' => $otherKey]
```